**Claude Code agent proxy profiles**

A Claude Code agent proxy profile is a named, reusable bundle of access policy that administrators bind to parts of the organization. The Claude Compliance API feed `GET /v1/compliance/activities` audits profiles with five types. `ccr_agent_proxy_profile_created` and `ccr_agent_proxy_profile_updated` record creation and configuration changes. `ccr_agent_proxy_profile_bound` records the policy being applied to Claude Code sessions in a scope, and `ccr_agent_proxy_profile_unbound` records its removal from that scope. `ccr_agent_proxy_profile_deleted` records a deletion, which removes the policy from everything the profile was bound to.